# Troubleshooting: confusing values in a plugin scan override's `scan` snapshot

This entry covers `claude_plugin_security_scan_override_updated` activities returned by the Compliance API at `GET /v1/compliance/activities`. Such an activity records that an administrator allowed a plugin version despite its security scan's verdict, or that the allowance was revoked. Its optional `scan` object is a snapshot of the security scan in effect for the version at that moment. The snapshot is null when the version had no scan or the scan's result could not be read.

**The activity contains two different `scan_id` values.**
The top-level `scan_id` identifies the scan whose verdict the decision applies to, while `scan.scan_id` identifies the scan that the snapshot describes. They differ when a newer completed scan had replaced the allowed one, or when the allowed scan was no longer on record.

**It is unclear whether two scans examined the same files.**
Compare `scan.content_hash`, a fingerprint of the scanned files. Scans with the same value scanned the same content.

**`content_hash` is null.**
Either the scan had not completed, or it was recorded before fingerprints were kept. With no fingerprint available, this field cannot show whether the content matches that of another scan.

**The verdict is `warn` or `fail`, and the cause is unclear.**
Read `scan.reason`, the main reason code behind the scan's own warn or fail verdict. One example is `"covert-record-tampering"`. The scan's own verdict is the one in `scan.assessment`. The field `reason` is optional and can be null.

**One reason code does not seem to cover everything.**
Check `scan.secondary_reasons`, an optional array of strings that holds further reason codes the scan reported.